Checking that a fix actually worked is part of the job of Anthropic's on-call Claude, which runs on Claude Tag. For this check it goes back to many of the MCP Connectors and tools that served it while investigating the CI incident. It also produces a post-mortem, which goes into the lessons.md incident log and the handoff situation report, or SITREP. As Sachin Malhotra described in August 2026, that write-up is required by the standing instructions kept in oncall.md.